**Q: I'd like Claude to work through a creative task methodically before it writes. How would I set that up? A concrete example would help.**

Give it process steps, meaning specific steps in the prompt for the model to follow. This approach makes Claude think through the problem systematically. For a story about a hidden talent, the prompt could read:

```text
Write a short story about a character who discovers a hidden talent.

1. Brainstorm 3 talents that would create dramatic tension
2. Pick the most interesting talent
3. Outline a pivotal scene that reveals the talent
4. Brainstorm 3 supporting character types that could increase the impact of this discovery
```

The four steps move from generating options to choosing one, then to planning the key scene and considering supporting characters. They control how Claude arrives at the story.